**Project tag endpoints share the Admin API rate limit**

The beta project tag endpoints draw on the organization's Claude Admin API rate limit. A request to them names a single project or adds a single value, so the size of a bulk job translates directly into a number of requests. Code that retags many projects or fills a tag key's list with many values should allow for the limit.